**A higher write price and a lower bill**

A speech-recognition team lets a Claude Opus 5.6 agent launch short training runs, each lasting around a quarter of an hour. One engineer proposes keeping cached context alive longer. Another objects that the longer option has a steeper write price.

Both are right about the Claude API's prompt cache, which stores prompt content for reuse. Writes to the 1-hour cache cost more than writes to the default 5-minute cache. Yet the 5-minute cache can expire while a fifteen-minute run is in progress, and in Anthropic's testing with Claude Opus 5.6 the 1-hour cache reduced the cost of tasks with long commands by about 20–25 percent.

That figure covers tasks with long commands. The team picks the 1-hour duration for the training agent and chooses separately for workloads whose commands finish within 5 minutes.